No free run is spent and no usage credits are billed when Claude Code turns down a pull request ultrareview over GitHub access. The refusal exists because the cloud session clones the PR's repository using the GitHub account linked to your Claude account, and a clone without access would fail. Claude Code v2.1.248 and later therefore check that access with the server before creating the session, whenever you run `/code-review ultra <PR#>` or `claude ultrareview <PR#>`.